A travel comparison prompt for the Claude app should state three things: the destinations under consideration, the time of travel, and what matters most to the traveler. It should then ask for a comparison spreadsheet that covers the dimensions the traveler cares about, such as culture, costs, activities, food, relaxation and ideal trip length. One example opens: "I'm planning a June vacation leaving from San Francisco, and I'm deciding between 5 destinations: Lisbon, Reykjavik, Dubrovnik, Kyoto, and Oaxaca."